**We pin image digests in our `cma-sandboxes` values. Now we're adding Python to the sandboxes. Do the existing digests stay valid?**

No. Pinned digests must be those of your own images once you build them. For the Claude Managed Agents (beta) Helm chart, adding tools such as Python or Git goes like this:

1. Build both images from the repository at the release's tag. The Install part of the chart's install guide on GitHub has the commands.
2. Push them to your registry as `cma-dispatcher` and `cma-sandbox`, with the chart's version as the tag, such as `0.1.2` for chart version 0.1.2.
3. Set `image.registry` to that registry.
4. Replace any pinned digests with the ones from your builds.

The dispatcher image is part of the rebuild even when only the sandbox gains tools.